`/claim-chart`, a skill in the litigation-legal plugin of Anthropic's claude-for-legal repository, chooses between two folders for its charts. When matter workspaces are enabled and a matter is active, it uses the first path below; otherwise it uses the second.

```
~/.claude/plugins/config/claude-for-legal/litigation-legal/matters/<matter-slug>/claim-charts/
~/.claude/plugins/config/claude-for-legal/litigation-legal/claim-charts/
```

Claude is told to confirm the active matter before writing, so that one matter's chart never lands in another matter's folder, to surface the path, and to append a one-line entry to the matter's `history.md`.